Wen has joined a project where a ticketing system was modernized, and the workspace holds several folders, including one containing nothing but comparison tests and their build files. She wants to know which folders will actually be graded.

The code-modernization plugin's `modernize-verify` command for Claude Code finds what was built according to the kind of move:

- Rewrite: each folder in `modernized/$system/`.
- Same-stack uplift (a newer version of the same technology): the working copy `modernized/$system-uplifted/`, whose units are named in the Code and Command lines of `BASELINE.md`.
- Reimagine (a rebuild on a new architecture): each service in `modernized/$system-reimagined/`.

Wen's comparison folder is test tooling. A folder that holds only test code and the files that build it, such as a parity harness, is listed as not judged and left out of the verdict. If nothing has been built, the command says so and stops.